A museum's events coordinator rewrites Claude's instructions for her Slack channel every season. The IT developer manages that channel with Terraform and has been copying her text into the configuration before each run so it survives.

Terraform's `ignore_changes` removes that chore. The Anthropic provider's Claude Tag resources (beta, Claude Enterprise organizations only) normally revert edits made in claude.ai or Slack to `enabled`, `instructions`, `model`, `environment_id`, and `guest_policy`. Listing a setting in the resource's `lifecycle` block keeps outside changes to it:

```hcl
lifecycle {
  ignore_changes = [settings.instructions]
}
```

The first apply is an exception: `ignore_changes` has no effect on it, and an omitted setting is still cleared. For a workspace, or a channel that is already set up, importing it first shows the stored values so they can be kept.